Names such as `type`, `status`, `action` and `actor.user_id` in Anthropic's sample Security posture detection queries are field names from the Compliance API Activity Feed. One extra name, `stored_at`, stands for the time you stored an activity in your security information and event management (SIEM) system. Anything else is a list or alias that you supply; `allowed_user_ids` in this clause is an example:

```sql
NOT (actor.type == "user_actor" AND actor.user_id IN allowed_user_ids)
```